**Q: I watch both the primary and child streams in Bedrock Managed Agents, and the same `agent.mcp_elicitation` showed up twice. Do I reply to both?**

Reply once. In the beta Managed Agents API on Amazon Bedrock, `agent.mcp_elicitation` is an MCP server's request for a person to act. When a child thread made the tool call, the event exists in two copies, one on the child's stream and one on the primary stream. Both share the same `id`, so deduplicate on it.

The copies differ in `session_thread_id`. On the primary stream's copy, it holds the id of the child thread that made the call. On the child's own stream it is null, and it is also null whenever the primary thread made the call.